**Besides mouse and keyboard control, which tools are worth declaring in a computer use request? Python SDK.**

Declare the text editor tool and the bash tool, which Claude typically uses alongside computer use. This Messages API call gives Claude Opus 5.6 all three:

```python
import anthropic

client = anthropic.Anthropic()

response = client.messages.create(
    model="claude-opus-5-6",
    max_tokens=1024,
    tools=[
        {"type": "computer_toolset_20260801"},
        {"type": "text_editor_20250728", "name": "str_replace_based_edit_tool"},
        {"type": "bash_20250124", "name": "bash"},
    ],
    messages=[{"role": "user", "content": "Save a picture of a cat to my desktop."}],
)
print(response)
```

Notice the difference in shape: the editor and bash entries each have a `name`, while the computer toolset entry consists of `type` alone. The request needs no beta header. The two extra tools are optional; what enables computer use is the `computer_toolset_20260801` entry.